An admin at a software vendor tries to push a fix into a plugin that an employee built for herself. The upload is forbidden, although the same key publishes the company's own plugins without trouble.

The Plugins API for Claude Enterprise organizations returns `403` when a request uploads to, changes the served version of, or sets the default for a member's plugin or personal marketplace. The served version is the one members get. Deleting a member's plugin is allowed, so `DELETE /v1/organizations/plugins/{plugin_id}` remains available to the admin.

The other cause of `403` to rule out is a key that lacks the required scope. `GET` endpoints accept `read:plugins`, and `POST` and `DELETE` endpoints accept `write:plugins`. His key already uploads elsewhere, which points to ownership as the reason. A `401` is a different problem: the `x-api-key` header is missing, or the Enterprise Admin API key is not recognized.